The markdown template in the StockPilot weekly-report skill (Anthropic's anthropics/cwc-workshops repository) opens with a title that names the warehouse, or "All Warehouses", and the date of the week. Four sections follow in order: Stockouts, Low Stock, Open POs (purchase orders) and Forecast Risk. Its headings are:

```markdown
# Inventory Report — {{warehouse or "All Warehouses"}} — week of {{date}}
## Stockouts (on_hand = 0)
## Low Stock (below reorder point)
## Open POs
## Forecast Risk
```